**My slide says "Claude gets 99.2% of Spanish questions right" for Sonnet 5.6. A teammate flagged it. What's wrong?**

The figure is relative to English. On Global-MMLU, the multilingual benchmark Anthropic reports, 99.2% for Spanish means that Claude Sonnet 5.6 reached 99.2% of its own English score. It is not the share of questions answered correctly. A corrected slide would say "In Spanish, Claude Sonnet 5.6 reaches 99.2% of its English score."

Each model is measured against its own English baseline, so the table is for comparing languages within one model and must not be used to rank models. Also avoid reading much into small gaps: differences of less than about 1 percentage point are within measurement noise, which covers Sonnet 5.6's 99.2% in Spanish versus 98.8% in German.